A refusal message can be the result when a model's safeguards flag a request during a Claude Security plugin scan that runs on Microsoft Foundry, Amazon Bedrock, or Google Cloud's Agent Platform. Whether that happens is determined by the setup of your deployment. The behavior it replaces is a second attempt at the flagged request, which Claude Code calls automatic model fallback.